Base agreements and their amendments are often privileged or confidential in their own right, and they are typically used for privileged analysis. A report built from them carries the same status under the privilege inheritance rule of amendment-history, a contract-tracing skill in Anthropic's claude-for-legal commercial-legal plugin. Four handling instructions follow: keep the report inside the privilege circle, file it with other privileged materials, begin it with the work-product header found under `## Outputs` in `~/.claude/plugins/config/claude-for-legal/commercial-legal/CLAUDE.md`, and remove that header before the report is delivered externally.